**`claude_apps` in tag grouping and filtering**

`claude_apps` replaces `claude_project` in a tag parameter of Claude Platform's Usage and Cost Analytics API to include chat and session tags in a report. It works for both grouping and filtering on the usage and cost endpoints (beta header `analytics-usage-cost-2026-08-24`). The group-by value has the form `tags.claude_apps[<key>]`, and a URL filter starts with `tags[`:

```
group_by[]=tags.claude_apps[cost_code]
tags[claude_apps][cost_code][]=CC-4410
```

Here `cost_code` and `CC-4410` stand for your own tag key and value.